# Code review: a script that lists tunnel certificates

A pull request moves an operations script from the Admin API endpoints at `/v1/organizations/tunnels` to the Claude API's Tunnels API. The submitted call was:

```bash
curl https://api.anthropic.com/v1/tunnels/$TUNNEL_ID/certificates \
    -H 'anthropic-version: 2026-10-21' \
    -H "Authorization: Bearer $ANTHROPIC_API_KEY"
```

**On the migration.** The direction is right. The Tunnels API at `/v1/tunnels` supersedes the Admin API tunnel endpoints, which remain available during a migration window.

**Blocking: the beta header is absent.** List Tunnel Certificates is part of a research preview, and the Tunnels API requires `mcp-tunnels-2026-06-22` among the values of `anthropic-beta`, a header typed as an array of AnthropicBeta values. The corrected call is:

```bash
curl https://api.anthropic.com/v1/tunnels/$TUNNEL_ID/certificates \
    -H 'anthropic-version: 2026-10-21' \
    -H 'anthropic-beta: mcp-tunnels-2026-06-22' \
    -H "Authorization: Bearer $ANTHROPIC_API_KEY"
```

**Other headers.** Besides `anthropic-beta` and the string `anthropic-version`, the endpoint accepts `anthropic-workspace-id`, a string. That one is optional, so leaving it out is acceptable.

**Parsing the result.** Certificates arrive inside the response's `data` array, not at the top level. In the example 200 response for this endpoint, a certificate object carries `id`, `tunnel_id`, `fingerprint`, `created_at`, `expires_at`, `archived_at` and a `type` of `"tunnel_certificate"`. Use those exact snake_case names when extracting values.

**Maintenance.** Please add a comment to the script noting that the Tunnels API may change without a deprecation period, so that whoever maintains it knows where to look first if the output shifts.